A pub-quiz company writes its trivia rounds with Claude and is switching to a newer Claude model. The developer swapped the model name, has a scoring script with a fixed set of prompts, and wonders how to rework instructions that were written for the previous model.

This is a model migration, and it is a valid reason to use the `/claude-api hillclimb` flow. Hill-climbing runs the eval, reads the failures, changes something in the app and runs again, so the quiz prompts can be tuned for the new model round by round.

A migration adds one requirement. Every proposed change has to account for the new model's breaking changes and its behavioral shifts, so the developer learns what those are for the target model alongside the loop. The usual prerequisites still hold: a runnable eval and proof that its numbers can be trusted.